# Briefing: Reading an Entry in claude-code-playground

**Subject.** The anthropics/claude-code-playground repository on GitHub holds Claude Code setups, skills and demos from the Anthropic DevRel team. Its entry README template tells a reader what to look for in an entry and where.

**Layout.** A README that follows the template opens with a sentence or two explaining what the entry is and why it is being shared. The headings that come after are "What this shows", "Demo", "How it was built", "Run it", "Notes / limitations", "Dependencies" and "Third-party notices".

**Where the history is.** "How it was built" includes an item called "Iterations", in which the author reports what was tried, what did not work and what was changed. The template's instruction to authors about it reads: "This is the most useful part; do not skip it."

**Where the caveats are.** "Notes / limitations" gathers four kinds of disclosure: known rough edges, things that are hard-coded, what the author would do differently, and anything a reader should not rely on. Someone planning to reuse an entry can check there for parts that the author does not vouch for.

**Status.** The template's footer says that the entry is shared as-is as part of claude-code-playground, that it is not an official Anthropic product, and that no support or maintenance is implied. It refers readers to the root README and LICENSE. The root README adds that examples may break as Claude Code, the Claude API and the models change, and that nothing in the repository is best-practice canon.